**Measuring a request that the counter won't accept**

Before shipping a change, the engineer behind a concert ticketing assistant wants a before-and-after figure for prompt size. Her script measured the old request without trouble, but the new one, which uses tool search, is refused.

The cause is a limit of the Claude API token-counting endpoint: it rejects server tools, and tool search is one. The workaround is to send the real request to the model with output capped at a single token:

```
max_tokens: 1
```

Then read the billed input from the response's usage meters: `input_tokens`, along with `cache_creation_input_tokens` and `cache_read_input_tokens` when caching is involved. This is an actual model call, so it is paid, though tiny. In the `/claude-api cost-optimize` workflow it falls under the standing approval rule for anything that spends tokens.